Windsor.ai for Paid Media, listed in the Claude marketplace, has dedicated reports for LinkedIn Ads and Amazon Ads. On LinkedIn Ads, the plugin reports leads by company, job title, seniority and industry. On Amazon Ads, it reports ACoS (advertising cost of sales), ROAS (return on ad spend), search terms and products.